**Ctrl+Z in Claude Code**

Ctrl+Z changed meaning in Claude Code during mid-2025. Version 1.0.33 (June 24, 2025) introduced it as the prompt input undo key, alongside the vim `u` command. Version 1.0.44 (July 7, 2025) reassigned Ctrl+Z to suspend Claude Code, and a suspended session is resumed by running:

```
fg
```

That release moved prompt input undo to Ctrl+U. Three days later, version 1.0.45 (July 10, 2025) moved undo once more, to Ctrl+_.